A product manager had Claude publish a launch-plan page in the morning, then spent the rest of the day in meetings. By evening he finds that Claude Code is no longer keeping an eye on the page. He never asked it to watch the page in the first place, and he never told it to stop.

This is how artifact watching behaves since Claude Code 2.1.283 (September 25, 2026). An artifact is a page that Claude publishes. That release changed a watch that was armed automatically to end after 3.5 hours with no activity. The change covered automatic watches only, not a watch that the user asked for.

He has two ways to re-arm it: publish the artifact again, or watch it again.